Before asking her small agency to cover a conference trip, freelance developer Adaeze had to write down which tools she would see in use. The agency's owner wanted a list of the actual pieces that a talk would put to work, not a general theme.

For the Code w/ Claude 2026 session "Building with Claude on Google Cloud," the listing supplies that list. It says the presenters will build their app "using Claude and Google Cloud alongside subagents, MCP servers, and custom skills." Claude and Google Cloud are the two named in the title, and three more pieces accompany them: subagents, MCP servers, and custom skills. The session is described as a live build of a feedback app, from zero to deployed in thirty minutes, so those tools are the ones used in that build. Adaeze copied all five items into her request.